**Can I tell the tool runner's compaction what to keep? And what happens if two parts of my code both request one?**

Yes, you can steer the summary. In the Anthropic TypeScript SDK, `runner.compactBeforeNextTurn()` takes the same config as the `compaction` param of `messages.create()`, which includes your own summarization instructions:

```ts
runner.compactBeforeNextTurn({ type: 'summarize', instructions: 'Keep the page URLs found so far.' });
```

The call schedules a compaction, which replaces the message history with a summary once the current turn is finished. Calling it again before that compaction runs replaces the pending one, so the later call's config is the one in effect. The runner must be created with `betas: ['compact-2026-09-04']`, since it does not add the beta for you.